**I'm looking through the Zoom plugin in Anthropic's knowledge-work-plugins repo and found `skills/general/RUNBOOK.md`. That file is mandatory for the skill to work, isn't it?**

No. The entrypoint of the Zoom plugin's `general` skill is `SKILL.md`. The runbook describes itself as "an operational convention (recommended), not a required skill file." Its title is "General Skill 5-Minute Preflight Runbook", and it sits in the repository's partner-built folder at `partner-built/zoom-plugin/skills/general/RUNBOOK.md`. It is a short checklist to run through before deep debugging, and also before troubleshooting an integration that spans several Zoom products. Among other things, it covers the integration surface, credentials, lifecycle order, event and state handling, cleanup and upgrades, quick probes and a decision tree.